During a Monday rush, an HR onboarding assistant had Claude API requests declined, although its dashboard showed reserved capacity left over. The developer had added the reserved tokens on top of the normal limits and treated the total as her ceiling.

That addition is the mistake. The reserved tokens are a Priority Tier commitment, under which the Claude API prioritizes requests over all others. Requests assigned to Priority Tier pull from both the Priority Tier capacity and the regular rate limits, so each one counts against both. If serving a request would exceed the rate limits, the request is declined.

Running out of committed capacity has a different result: those requests automatically fall back to standard tier. The assistant's throttle should therefore keep traffic within the regular rate limits. Service tiers are legacy, and Priority Tier remains only for existing commitments, through their contract end date.